"Confirm Integration Surface" is the first step of the Contact Center Android 5-Minute Preflight Runbook in the Zoom plugin for Claude. The step asks the developer to confirm the channel target and the integration mode for Android. The runbook notes that the Contact Center app path and the web embed path have different lifecycle rules. For mobile SDKs, it adds two items to verify: the native service lifecycle and the order in which listeners are registered.